Parsing a Zoom webhook's JSON and then pretty-printing or re-stringifying it can yield a body that differs from the original bytes, and when that happens signature verification fails. The signature material has to be the raw body as it arrived. For this reason the Webhooks 5-Minute Preflight Runbook, part of the partner-built Zoom plugin in Anthropic's knowledge-work-plugins repository, warns against re-serializing parsed JSON when checking `x-zm-signature`.